An archiving connector pulls Claude Code conversations into a company's records system. Midway through a huge conversation it receives a 429, and the on-call engineer is puzzled because the connector sends very little traffic.

The engineer should check `error.details.error_code`. On a very large session, the Claude Compliance API's local session messages endpoint (`GET /v1/compliance/apps/sessions/local/{session_id}/messages`, Claude Enterprise only, covering sessions on users' machines) might return 429 with the code `transcript_read_server_busy`. This code does not mean the organization exceeded a rate limit.

The right response is a retry. Read the number of seconds in the `retry-after` header, wait that long, and send the identical request again. If the request carried a `page` pagination cursor, keep the same value. This differs from the 400 that says a page is too large to read, which should not be retried.